**Where `disableRemotePreviewScripts` is read**

`disableRemotePreviewScripts`, which keeps scripts from running in HTML files opened in SSH or WSL sessions, is read by the Claude desktop app from managed settings, the settings an organization deploys. The app does not pick the key up from the remote machine or from the WSL distribution. The terminal Claude Code CLI ignores it. Its default is unset, which has no effect, and a value of `false` does not turn scripts off either.